**Q: Is there any platform where domain lists for Claude Managed Agents are out of beta? I was hoping the first-party Claude API was ahead of the clouds.**

There isn't one. Wherever Managed Agents is listed for web domain restrictions, its status is Beta. That means the Claude API, Claude Platform on AWS, and Claude Models on Google Cloud (Anthropic managed) all stand at the same stage, each for all models. The required beta header is `managed-agents-2026-04-01`.

If you need Available status for `allowed_domains` or `blocked_domains`, look at the Messages API, where you set those fields on the `web_search` or `web_fetch` tool in the request. No required beta header is listed for that route.